Claude still answers questions about truck availability at a moving company, so the developer assumes that this afternoon's certificate renewal worked. The log tells a different story: its last relevant line is an error.

On an MCP tunnel in Claude Enterprise, the `mcp-proxy` log shows `TLS certificate reloaded` within 2 minutes of writing new files. When that line is missing, the log points to the cause:

* **`reload cert failed` with no reload after it:** The proxy still serves the old certificate. Correct the files, because requests fail when the certificate in use expires.
* **No failure at all:** The proxy didn't see the files, so check that they were written to this install. The exception is a Docker Compose install where `mv` or `install` replaced the files; there, create both containers again.

Read the log on each install.